`parallel-api` is a skill included in the Parallel plugin for Claude, intended for building apps and agents on the Parallel API. Its description names six parts of that API: Search, Extract, Responses, Task, Decisions and Monitor. They can be reached through the `parallel-web` SDKs, which exist for Python and TypeScript, or through REST.